**The registered gateway limit in Claude Tag federated agent access**

The gateway limit in Claude Tag federated agent access caps an organization at 5 registered gateways. A gateway is the connection type in which the organization's own service verifies Claude's identity token on every request, but the limit covers more than those services. Token endpoints of connected authorization servers count toward the same 5. Removing a server from the **Authorization servers** table leaves its audience address registered as a gateway, so freeing the place also takes clicking **Remove** in that address's row of the **Gateways** table.